No converter is written for a payer in the anthropics/healthcare fraud-detection skill until the user has signed off on the column mapping, a step that the LOAD-CLAIMS guide calls the design review. What the user reviews covers every canonical column, each paired with its source expression or marked `NULL — not present in source`. Unless `$CLAUDE_HEALTHCARE_DATA` replaces the parent directory `~/.claude/data/healthcare`, the document is saved as `~/.claude/data/healthcare/fraud-detection/ingest/<payer>/mapping.md`.